**The `display` field prevents silent content loss on Claude Opus 5.6**

`display`, a field of the Messages API `thinking` parameter, requests summaries from Claude Opus 5.6. Without it, an interface might stop showing progress text or reasoning after a migration, and no error signals the change. What was visible before depends on the earlier model:

- Claude Opus 5, 4.8, 4.7, 4.6, 4.5, 4.1 and Claude Sonnet 5 put all text between tool calls in `text` blocks.
- Claude Sonnet 5.5 with `between_tools` gives a summary in each progress update.
- Claude Opus 4.6, 4.5 and 4.1 summarize their reasoning by default when thinking is on.